**Q: Does Claude Fable 5.2 have fresher training data than Fable 5.1?**

No. Despite the higher version number, Claude Fable 5.2 has the same knowledge cutoff as Claude Fable 5.1: each was trained on data up until June 2026. A knowledge cutoff marks where a model's training data ends, so both Fable 5.2 and Fable 5.1 may be unaware of events or information from after June 2026, and their answers about such events may be inaccurate. Within the Fable line, the difference in cutoff shows up against Claude Fable 5, whose training data runs only until January 2026.